Opening a credential-free service to Claude, shutting off Claude's requests to a particular host, and reviewing which hosts a Bundle permits or refuses are all network-control tasks in Claude Tag. One feature covers them: the domain entry. You add it to a Claude Tag Bundle, list the hosts it names, and set its action to `allow` or `block`. Programmatic access comes through the beta Claude Tag API, which only Claude Enterprise organizations can use.